A developer who wants Claude Managed Agents sessions to run on infrastructure they control has two styles of example to choose from. In one, a poller on the host claims sessions, and the four demos of that kind are `docker`, `docker-memory`, `archil` and `openshell`. In the other, a webhook starts the work, and its five variants are `cloudflare-containers`, `cloudflare-worker`, `daytona`, `modal` and `vercel`. Both sets live in Anthropic's claude-quickstarts repository on GitHub, under `managed-agents/self-hosted-sandboxes`.